**Does declaring the wait tool have any hidden overhead in the prompt?**

A small one is possible. The wait tool is part of async tools on the Claude Messages API: Claude calls it when it has nothing else to do or say until a slow tool's result arrives. When it's listed in `tools`, the API might add a short paragraph to the system prompt.

That paragraph isn't counted toward input tokens. It does occupy part of the context window, though, so allow for it if your conversations run close to the limit. This differs from the text that the API adds to running and late tool results, which does count as input tokens. You don't write or parse either kind.